Two friends compare notes over lunch. One posts short clips for his cooking channel, and the other works at a television studio. He has heard of a Claude-powered video tool and wonders whether it is meant for someone working alone on social media or only for big productions like hers.

The tool is OpenArt, and its Claude Marketplace listing names both of them. OpenArt is an AI video agent platform for three groups: advertising and marketing teams, film and TV studios, and social media creators. The cook belongs to the third group and his friend to the second. A colleague of theirs who makes ads at an agency would fall under the first. The listing says OpenArt's agents are powered by Claude.